**I'd assumed Claude Science was designed with checkable results in mind, since in our lab anything we can't reproduce is useless. Is that a fair reading of what Anthropic says?**

Yes, that matches Anthropic's description. The Claude Science product guide says the application, which is in beta, is built to "produce results that can be traced, reproduced, and defended." The same statement names a second design aim, which concerns where the work happens: Claude Science is built to run next to the scientist's data. Both are Anthropic's claims about how it built this life science application, so the guide's stated intent covers data proximity along with traceable, reproducible and defensible output.